**How to sequence Compliance API setup across linked Claude organizations**

The Compliance API reads records for audits. The order of the setup steps matters, because a key's creation time affects what it can read.

1. **Check for a parent organization.** A company with Claude Enterprise (the organization type for Claude apps such as claude.ai) normally has a parent that holds linked organizations. Those can be Claude Enterprise organizations or Claude Console organizations (the type for building with the Claude API). The parent is also the place where single sign-on is set up for all of them. A Claude Console organization may have no parent and stand alone.

2. **With a parent, turn the Compliance API on there, once.** It then applies to every organization linked to that parent, so the step is not repeated for each one.

3. **Choose the admin key that matches the organization.** A Console Admin API key manages a whole Claude Console organization, and creating one is reserved for admins. An Enterprise Admin API key manages a Claude Enterprise organization through the APIs that its scopes cover, so look at the scopes when planning what a program will call.

4. **For a Claude Console organization, create the key after the feature is on.** Activity records, known as the Activity Feed, are readable through the Compliance API with a Console Admin API key that was created after the Compliance API was turned on. A key left over from earlier automation does not meet that condition, so have an admin create a new one.

5. **Read the Activity Feed** with the new Console Admin API key.